The person who maintains a retailer's help articles is tired of rewriting them by hand whenever a new question starts recurring, and asks whether support software could learn from past conversations. At the time of Anthropic's customer story, Tidio was developing self-learning loops for its Claude-powered Lyro agent. In these loops Claude analyzes past interactions, extracts valuable knowledge and feeds it back into Tidio's knowledge base. Tidio CTO Marcin Gwizdała explained the rule: "If a question and answer look repeatable, we extract it as knowledge and put it into the agent to create a continuously improving system." The story described this as work in development. Tidio's stated goals then were 80% automation rates and expansion into a comprehensive multi-channel help desk solution.